Priya's support-automation app connects to an MCP (Model Context Protocol) server called `tickets`. She wants her summarizing helper agent to keep its ordinary tools but lose everything that server offers. Her workaround so far is a hand-typed list of each ticket tool's name.

The Claude Agent SDK handles this with the `disallowedTools` field of an `AgentDefinition`, an array of tool names to remove from a subagent's tool set. Besides single names, it takes server-level patterns. Either `mcp__tickets` or `mcp__tickets__*` (the general forms are `mcp__server` and `mcp__server__*`) strips every tool from that one server, while `mcp__*` strips every MCP tool from any server. In TypeScript:

```typescript
const agents = {
  summarizer: {
    description: "Summarizes notes. Use for short written summaries.",
    prompt: "You write concise summaries.",
    disallowedTools: ["mcp__tickets__*"]
  }
};
```